**Before and after Resume: following one agent and its sessions**

Suppose that an agent in Claude Managed Agents was flagged by risk detection and an administrator paused it while working on the fix. This walkthrough tracks what changes as the pause is lifted.

*While paused.* The sessions that were running have stopped. New sessions can't start. The sandboxes of all the agent's sessions have ended. The administrator uses this time to apply the fix and to update the existing sessions, and both tasks come before resuming.

*Lifting the pause.* It takes two clicks: **Resume**, then **Resume agent** to confirm.

*After resuming.* Four things hold:

- New sessions are allowed to start again.
- A session that the pause stopped continues at its next message.
- The ended sandboxes stay ended, including the sandbox of a session that continues.
- Another pause is possible. With automatic pause turned on in risk detection, the next check can pause the agent again.

For example, take a session that was running when the pause began. The pause stopped it and ended its sandbox. The administrator updated its tools and resumed the agent. When the next message reaches that session, it continues, but the resume did not return the sandbox that it had before. If the agent is later found paused again, automatic pause is one possible cause when it is on.